**My plan was to apply all the test changes to the Keycloak realm together, run one call from our self-hosted Claude Managed Agents test agent, and clean up at the end. Good enough?**

No. Each change gets its own cycle: make the change, have the test agent call a tool, and undo the change. After every undo, the same call must work again.

Take the **Custom audience mapping** on the deployment's client. Change its value, call a tool, and look for an `answer` of `invalid_grant` in the session's deployment log. Put the original value back, repeat that call, and confirm that it succeeds before you start the next test. Each of these calls needs a new session and a vault credential with every scope.